**Q: I came across a plugin called `data` in Anthropic's knowledge-work-plugins repo. Is it a Claude Code-only thing?**

No. The Data Analyst plugin, named `data` in the GitHub repository anthropics/knowledge-work-plugins, is primarily designed for Cowork, Anthropic's agentic desktop application. It also works in Claude Code, so Claude Code users can use it, but Cowork is the main target.

The plugin covers five areas of analyst work: SQL queries, data exploration, visualization, dashboards and insight generation. On compatibility, its README says it "Works with any data warehouse, any SQL dialect, and any analytics stack," so Anthropic does not present it as tied to one database vendor or one set of tools.